**Replaying a saved conversation returns a 400**

A language-school lesson builder has a "continue in a new session" feature that copies stored content blocks into a fresh message. It fails whenever the old session included guidance from a consulting model.

The stored content contains a placeholder from the advisor in Claude Managed Agents (beta), the model that the primary thread consults mid-turn. Some advisor models deliver `[{"type": "redacted"}]` to clients in place of readable advice. Clients can't send `redacted` blocks themselves, and an event containing one is rejected with a 400 validation error. The copy step must leave those blocks out.

Choosing a plaintext advisor such as Claude Opus 4.8 doesn't remove the need for this. A model's policy can change with no change to the API, so the app should handle both `text` and `redacted` blocks. Advisor thinking is never surfaced. On Amazon Bedrock, advisor models are unavailable.